# Reporting a Claude Code CLI problem on a cloud provider

A developer whose Claude Code CLI misbehaves on a cloud provider takes the issue to the Anthropic account team, after one preparatory step. That step saves an archive on the local machine. In a cloud provider setup it transmits nothing by itself, and the contents stay on the computer until the file is sent. The command that produces the archive is:

```
/feedback
```